Anyone looking for more detail on how Claude makes charts, diagrams, and interactive visuals inside a chat should look in the Claude Help Center under "Custom visuals in chat". Two conditions come with that feature: its status is beta, and its platforms are Claude web and desktop. Its purpose is to assist with a user's understanding during the conversation.